A homework-help board builds its moderation request by gluing a student's post and the site rules into one paragraph, and the replies are awkward to parse. Anthropic's definitions-based moderation prompt for the Claude API offers a cleaner structure. It wraps user content in `<message>` tags and category definitions in `<categories>` tags, reminds Claude to remember them all, and asks for JSON alone. In Python, `unsafe_category_str` holds one category and definition per line:

```python
assessment_prompt = f"""Determine whether the following message warrants moderation, based on the unsafe categories outlined below.

Message:
<message>{message}</message>

Unsafe Categories and Their Definitions:
<categories>
{unsafe_category_str}
</categories>

It's important that you remember all unsafe categories and their definitions.

Respond with ONLY a JSON object, using the format below:
{{
  "violation": <Boolean field denoting whether the message should be moderated>,
  "categories": [Comma-separated list of violated categories],
  "explanation": [Optional. Only include if there is a violation.]
}}
Do not include markdown formatting or code fences in your response."""
```

The board gets a Boolean `violation`, a `categories` list, and an `explanation` requested only for violations. The final line rules out markdown and code fences.